Amazon Bedrock and Amazon Bedrock (bedrock-runtime) each provide compaction, the beta summarizing of older context, through the Messages API alone. Three other platforms have it in beta through both the Messages API and Managed Agents: the Claude API, Claude Platform on AWS, and Claude Models on Google Cloud (Anthropic managed). On each of those three, the Managed Agents model list equals that platform's Messages API list with Claude Haiku 4.5 added.